While cleaning up after a leaked automation key, a developer at a library consortium notices that one of its links to Claude, the oldest one serving the interlibrary-loan servers, carries a different notice from the rest.

That research preview MCP tunnel in Claude Enterprise says "This is a beta tunnel." When a Tunnels API key could be exposed, a tunnel with this banner follows the beta tunnel steps:

1. An Owner revokes each active Tunnels API key with **Manage keys** under **Tunnels API** on the **Tunnels** page.
2. In **Organization settings > Connectors**, an Owner removes each custom connector pointing at the tunnel domain.
3. The Owner archives the tunnel. Archiving is permanent.
4. The consortium contacts its Anthropic account team.

For its other research preview tunnels, the Beta token is treated as exposed and rotated. The response then ends with a check of each tunnel.